`error.type` was added to Claude Code's OpenTelemetry spans in version 2.1.346, together with request settings and tool names. The release also changed how a failed turn is recorded: it now has the status error. Because of that, the Claude Code changelog advises users to check any dashboards and alerts that count the error status.